Tomás runs several administrative scripts with his organization's Admin API key. He copied one of them to pull the list of federation rules, and that key does not work for the new call.

The credential type is the problem. In the Claude API's beta organization API, List Federation Rules (`GET /v1/organizations/federation_rules`) does not accept Admin API keys. It requires an OAuth access token that carries the `org:admin` scope, and there are two ways to get one. The first is to log in from the command line:

```bash
ant auth login --scope org:admin
```

The second is to obtain the token through a workload identity federation rule. Whichever route Tomás takes, his script sends the resulting token in the `Authorization: Bearer` header in place of the Admin API key.